Out of 59 proof-checking patterns drawn from real research sessions, 13 can be run with no grep, no fetch and no compute. That is how the math-olympiad skill in Anthropic's claude-plugins-official GitHub repository describes the origin of its selection. Those 13 tool-free checks make up the reference file "Verifier Patterns — Olympiad Subset" (`verifier_patterns.md`), which is meant for a verifier working with reasoning only.